**Comparing the Two Core Skills in Qodo Skills**

The Qodo Skills plugin, which links Claude Code to the Qodo platform, includes two core skills. One is named `get-qodo-rules` and the other `qodo-pr-resolver`. They draw on different material and do different work with it.

| | `get-qodo-rules` | `qodo-pr-resolver` |
|---|---|---|
| What it retrieves | The team's coding standards | Qodo review comments |
| Where it retrieves them from | The Qodo API | Open pull requests |
| What it does with them | Applies them during code generation, refactoring and review tasks | Lets the user fix the issues interactively or in batch mode |

As the plugin's marketplace listing describes it, `get-qodo-rules` is the standards skill. It obtains the team's coding standards through the Qodo API, then puts them to use in three kinds of task: generating code, refactoring code and reviewing code.

The second skill starts from feedback that already exists. `qodo-pr-resolver` collects the review comments that Qodo has left on an open pull request (PR), and the user works through the issues either interactively or as a batch. The skill also provides automatic commits and PR summary comments.

The practical difference is the input that each one needs. A set of team standards is what `get-qodo-rules` works from, whereas `qodo-pr-resolver` works from comments on a pull request that is still open.

Four platforms are supported by Qodo Skills: GitHub, GitLab, Bitbucket and Azure DevOps.